An organization that wants a coding agent to write code, create tests and open pull requests, while admins keep control over what it may do, is the audience for Claude Code for Enterprise from Anthropic. The stated aim is that a team spends its time on decisions instead of implementation. Features are built from natural-language requests, and because the agent reads the whole codebase it can assist with migrating legacy code and debugging across files. Baseline permissions come from admins; where a developer adds a rule, the managed rule outranks it.